Local development shortcuts don't work when Anthropic is the caller. Pointing it at `localhost` gets the URL refused, and so does writing an IPv6 address as the host. A private, loopback, or carrier-grade NAT address is turned away when the connection is attempted. Wrapping the machine in ngrok or a similar tunnel fails as well, since Anthropic's network policy blocks reverse-tunnel hosts. For Inference hooks (Claude Enterprise only), the AI security server that issues verdicts belongs on a domain under your control.